"Effective" in the name Get effective organization settings (Anthropic's Compliance API, `GET /v1/compliance/organizations/{org_uuid}/settings`) means enforced, as opposed to merely configured. Before a value is returned, it has passed through regulatory restrictions such as HIPAA, feature-availability rules, defaults for the organization's type, and dependencies between features. The result can therefore differ from the choice an administrator made. Read each value as what applies to the organization after all of those layers.